# Worked example: a 400,000-token request to Claude Fable 5.2 in fast mode

An analyst sends a 400,000-token archive of reports to Claude Fable 5.2 through the Claude API and receives a 5,000-token answer. The request uses fast mode, the premium-priced option that raises output tokens per second by up to 2.5x.

**The rate.** Claude Fable 5.2 shares the highest listed fast mode prices with Claude Mythos 5.2, at $16 per million input tokens and $80 per million output tokens. Fast mode prices hold across the full context window, so passing 200k input tokens does not change the per-token rate.

**Without caching.** Input costs 0.4 × $16 = $6.40 and output costs 0.005 × $80 = $0.40, for a total of $6.80.

**With prompt caching.** The analyst expects follow-up questions, so the archive is cached. Caching multipliers are applied to the fast mode price. A 5-minute cache write at 1.25x comes to $20 per million tokens, or $8.00 for the archive. A cache hit on Claude Fable 5.2 uses a 0.025x multiplier, which gives $0.40 per million tokens, or $0.16 for each follow-up that reads the archive. At standard speed the same hit is listed at $0.20 per million tokens.

**With US-only inference.** Setting `inference_geo: "us"` adds the 1.1x data residency multiplier on top of fast mode prices, so the uncached $6.80 becomes $7.48.

**Adapting the numbers.** The 0.025x hit multiplier belongs only to Claude Fable 5.2, Mythos 5.2, Fable 5.1 and Mythos 5.1. Claude Opus 5.6, Opus 5.5, Sonnet 5.6 and Sonnet 5.5 use 0.05x. Every other model uses 0.1x, among them Claude Opus 5, Sonnet 5 and Fable 5.